**Q: I know bad output when I see it, but I can't put my check into words for a Claude Code skill. Any trick?**

Ask Claude for best practices first, then edit from there. That's the advice in Delba de Oliveira's article "Building verification loops in Claude Code with skills" (July 22, 2026) for developers struggling to articulate a verification check. The reasoning is that your version probably differs from Claude's on a few specific points, and those differences are exactly what you want to capture in the check.